A data engineer named Tomás runs a Python service that hands out datasets, and he wants it to answer only requests from Claude Code sessions on his team's servers. His first attempt passed the bearer value straight to a JWT decoder without removing its prefix.

Session tokens in a Claude Code self-hosted environment, a public beta on Team and Enterprise plans, are JWTs behind an `sk-ant-cc-` prefix. With PyJWT, he rejects values that lack the prefix, removes it, gets the signing key from Anthropic's published key set, and decodes against his `ccpool_...` environment ID. A separate check then confirms the role.

```python
import jwt
from jwt import PyJWKClient

PREFIX = "sk-ant-cc-"
EXPECTED_POOL_ID = "ccpool_..."

jwks = PyJWKClient("https://api.anthropic.com/v1/code/.well-known/jwks.json")


def verify_session_token(raw: str) -> dict:
    if not raw.startswith(PREFIX):
        raise ValueError("not a self-hosted runner session token")
    token = raw.removeprefix(PREFIX)

    signing_key = jwks.get_signing_key_from_jwt(token)
    payload = jwt.decode(
        token,
        signing_key.key,
        algorithms=["ES256", "ES384", "ES512"],
        issuer="ccr",
        audience=EXPECTED_POOL_ID,
    )

    if payload.get("ccr:role") != "session_worker":
        raise ValueError("token is not a session_worker token")
    return payload
```

If the session sits behind a self-hosted Agent Proxy, its default token works only through the proxy; verifying tokens requires registering the runner directly.